**Q: My workflow hit a usage limit in the terminal and paused. I logged in again, figuring it would pick right back up, but it's just sitting there. How do I get it moving?**

Type a prompt. Claude Code 2.1.327 (November 17, 2026) changed a workflow paused at a usage limit in the terminal to stay paused after a login. The pause lasts until one of two things happens: the earlier login returns, or you type a prompt. A new login alone doesn't end it, so a workflow that is still waiting at that point is behaving as the release intended rather than hanging.